**Verifying Zoom callback signatures in the scribe skill**

Checking the signature on a callback from Zoom takes an HMAC secret, meaning a key for a hash-based message authentication code. The Zoom plugin's scribe skill does not require this secret, but its environment-variable reference recommends setting it. In that reference, which ships with the partner-built Zoom plugin in the anthropics/knowledge-work-plugins repository, the variable that stores the secret is `WEBHOOK_SECRET`.